**Troubleshooting Claude Code: errors that trace back to `~/.claude.json`**

Claude Code keeps your account details and per-project state in `~/.claude.json`. Two command-line errors come from trouble with this file.

**Symptom 1: `claude import` exits with code 1**

```text
Could not read Claude Code config — run `claude` with no arguments to recover it.
```

*Cause.* Claude Code can't parse the file. The `import` subcommand reads it to check availability, but it doesn't show the recovery dialog that an interactive session shows, so it stops.

*Fix.* Run `claude` with no arguments. Claude Code detects the invalid file and offers to reset it, after which you run `claude import` again. If you edited the file by hand and want to keep those edits, open it in an editor and correct the JSON syntax instead of resetting, then rerun the import.

**Symptom 2: an MCP server "was not saved to" or "was not removed from" `~/.claude.json`**

*Cause.* A command such as `claude mcp add` or `claude mcp remove` didn't get the change into the file. Other Claude Code processes may have kept it locked, or it may be read-only or protected by a sandbox.

*Fix for a lock.* The command waits about 10 to 20 seconds for the lock and then gives up without writing. Repeat it with a longer wait, given in milliseconds:

```bash
CLAUDE_CODE_CONFIG_LOCK_WAIT_MS=60000 claude mcp remove example
```

The value `60000` allows up to a minute. Versions before v2.1.318 didn't read this variable.

*Fix for a read-only or sandbox-protected file.* Make the file named in the message writable and run the same command again, or run the command outside the sandbox.